**Q: I figured the Go SDK had no support for skills and that I'd be writing raw HTTP requests. Is that wrong?**

It is. The Anthropic Go SDK has a `client.Skills` service with typed methods for the /v1/skills endpoints.

To create a skill, call `client.Skills.New` with a context and an `anthropic.SkillNewParams`. It sends POST /v1/skills. To retrieve one, call `client.Skills.Get` with a context, the skill ID as a string and an `anthropic.SkillGetParams`. It sends GET /v1/skills/{skill_id}. The two methods share a return type, `(*anthropic.Skill, error)`.

```go
// params is an anthropic.SkillNewParams
created, err := client.Skills.New(ctx, params)

// query is an anthropic.SkillGetParams
fetched, err := client.Skills.Get(ctx, skillID, query)
```